To gate dangerous actions, a cloud storage cleanup tool uses a shortcut: if Claude asked a question and the next message has the `user` role, deletion is unlocked. One afternoon Claude asks, "May I remove the old project folders?" and ends its turn while a duplicate-file scan is still going.

The scan is an async tool call on the Claude Messages API. The application answered it at once with `status: "running"`, and when the scan finishes it sends the late `tool_result` in a `user` message. No person wrote that message, and it must not be counted as the user's approval of a risky call.

Claude's response to the late result can call tools or end the turn again, so a delete call could come next. The cleanup tool should record approval only when the person actually answers, and it should check that record before running the deletion.